A firmware developer sends the help desk a Claude Code error that ends with `If other sessions work and this one keeps failing, start a new session`. The company connects through an LLM gateway, a proxy in front of the model provider.

That line follows a failed recovery. When Claude Code doesn't recognize a gateway's `400` or `422` body on a request carrying `thinking` or `redacted_thinking` blocks from earlier turns, it can retry once unchanged and once without those blocks. If the gateway rejects both, another retry of the same request can follow, such as the retry without tool search. If none does, the developer sees the original error followed by that line, and later requests carry the blocks again. The help desk should ask whether the gateway rewrites upstream error bodies; if so, it should forward them unmodified. Otherwise the operator has nothing to change.